After a structure prediction job is killed for using too much memory, a structural biologist assumes the GPU was too small and starts asking about bigger cards. The Binder Gauntlet cluster troubleshooting table, in Anthropic's anthropics/life-sciences repository, separates two kinds of memory. A Kubernetes status of `OOMKilled` means the container hit its memory limit, which is host memory, not GPU memory. The fix is to raise the Job's memory limit, and the guide notes that alignment-based and diffusion-based predictors need more. Running out of GPU memory looks different: it shows up in the job's log rather than as `OOMKilled`. For that case the remedies are smaller batches or one predictor per job.